**Collecting a GitHub username from the user in MCP**

To receive an answer like the following from a Model Context Protocol (MCP) client, placed in its `InputResponses` map,

```json
"github_login": {"action": "accept", "content": {"name": "octocat"}}
```

a server on the 2026-07-28 specification first adds an entry with that key to `inputRequests`. The entry sets `mode` to `form`, gives a `message`, and supplies a `requestedSchema` requiring a string `name`:

```json
"github_login": {"method": "elicitation/create", "params": {"mode": "form", "message": "Please provide your GitHub username", "requestedSchema": {"type": "object", "properties": {"name": {"type": "string"}}, "required": ["name"]}}}
```

This is elicitation carried by the Multi Round-Trip Requests (MRTR) pattern, using the method `elicitation/create`.